**Here's a strange one: my long-horizon coding agent demo sessions never start, and there's no GitHub comment, no logs, nothing. What could fail that quietly?**

LEARNINGS.md in `anthropics/riv2025-long-horizon-coding-agent-demo` identifies a shell `AWS_REGION` leak as the root cause of that symptom. Running `make update-runtime-env` from a shell with `export AWS_REGION=<WRONG_REGION>` baked the wrong region into the runtime's environment.

All the secrets lived in the target region, so Secrets Manager lookups broke and `get_github_token()` returned `None`. The handler then immediately yielded an error and returned. It posted no GitHub comment and made no SSM write. CloudWatch received no logs either, because the OTEL exporter never ran long enough to export them. The document says the failure was completely invisible by every observability channel.